Cleanup code in a market-research dashboard tries to halt an agent and throw away its session in one move, but the session still shows as `running` and will not go away. The agent had several workflow runs open.

On Claude Managed Agents (beta), the `user.interrupt` event stops the model response but ends no workflow run, and an open run can keep the session `running`. A running session cannot be archived or deleted. The cleanup code needs this sequence:

1. Send `user.interrupt` by itself.
2. Because runs are open, also send a `user.message` asking the agent to stop them.
3. Wait until the session is `idle`.
4. Archive or delete the session.

Archiving preserves the history and blocks new events. Deleting is permanent and removes the record, the events, and the sandbox, so it suits only sessions whose history is no longer needed.